**Hi all, I'm fairly new to git internals. Claude Code refused to make a worktree and said `The repository git config defines a filter driver whose name cannot be neutralized (contains "=" or a newline)`. What am I supposed to change?**

Open the repository's `.git/config` and look at the filter drivers defined there. A filter driver is a shell command configured for git, and Claude Code skips the repository's own drivers while creating a worktree. As the message says, one of yours has an `=` or a newline in its name. You have two options: rename that driver, or remove it from `.git/config`. After either change, retry.